**Q: My Claude API research agent works with long PDF reports and big tables of sensor readings. Same fix for both if I want them out of the context?**

The goal is shared, but the mechanisms differ. For the reports, write a tool that returns only the page or the fields the task needs, so the rest of the document never enters Claude's context. For the tabular readings, use code execution, which lets Claude query a file in a sandbox. Neither is free: each can cost an extra call or tokens elsewhere, and Claude may use turns fetching material it used to read inline. Test each on an eval before keeping it, and since you're editing `tools`, deploy the change between conversations.